**Authentication cookies on claude.ai and related Anthropic domains**

Authentication on anthropic.com, claude.ai and console.anthropic.com is handled by three cookies that Anthropic sets itself as the first party. They are classed as necessary, meaning they support basic functionality and cannot be declined. The shortest-lived, at 1 hour, is `sessionKeyV2`. A lifespan of 12 hours belongs to `activitySessionId`, and the longest, 1 month, belongs to `sessionKey`.